A nurse applying for a new hospital post wants a resume and a cover letter as clean PDF files, and she would rather not spend the evening adjusting margins in a word processor. She asks whether Claude has an add-on for this kind of document.

LaTeX to PDF is a plugin listed in the Claude marketplace, at claude.com/marketplace/plugins/latex-to-pdf. Its listing says it is for getting "a resume, CV, cover letter, paper or set of slides as a PDF." Both of her documents are on that list. LaTeX, named in the plugin's title, is a typesetting language whose files are compiled into finished pages. To get the plugin, she opens its listing and selects "Add to Claude", which opens in a new tab. The same plugin would also cover a paper or a set of slides if she needed one later.